An administrator is writing an internal FAQ for staff who are starting to use Claude for PowerPoint. Under "How long is my content kept?" he is about to paste the custom retention period that his organization set for Claude.

That answer would be wrong, because Claude for PowerPoint does not inherit custom data retention settings an organization might have set. The add-in's inputs and outputs are deleted on the backend within 30 days of receipt or generation. Exceptions exist, and Anthropic's privacy article "How long do you store my organization's data?" outlines them. His FAQ should also mention that data is cached for a number of hours after deletion, which lets users access context in recently closed presentations. The accurate entry therefore lists the 30-day window, the exceptions in that article, and the temporary cache.